**Q: How long does the prompt cache stay alive, and does it matter when Claude Opus 5.6 waits on a slow build?**

The default lifetime is 5 minutes, and it does matter. Claude Opus 5.6 can be more likely to run long commands or tests, and the cache can expire before such a command finishes. When your commands outlast those 5 minutes, use the 1-hour cache duration.

Anthropic tested this on tasks with long commands, and the 1-hour cache reduced their cost by about 20–25 percent.

There is a price on the other side: writes to the 1-hour cache cost more. Look at how long your commands run, and choose the duration that fits that workload.